**Anthropic Java SDK 2.47.0**

Version 2.47.0 of the Anthropic Java SDK, dated 2026-06-30, added support for five Claude Managed Agents capabilities. These were event delta streaming, agent overrides, reverse pagination, vault credential injection scoping, and webhook events for agents and deployments. It shared its release date with version 2.46.0, which added claude-sonnet-5.